**Design note: one vault per end user in Claude Managed Agents (Ruby SDK)**

An assistant built on Claude Managed Agents may call MCP servers such as Slack or GitHub on behalf of many people. An MCP server is an external service that exposes tools to the agent. The agent definition lists those servers in `mcp_servers` and carries no authentication for them. The secrets live in a vault, a container for MCP credentials that is attached when a session starts. Because of this split, one persistent agent can serve every user while each session brings its own vault. All of the calls below are in the Ruby SDK's `client.beta` namespace.

**Creation.** The application makes a vault for each person and records its own identifier for that person in `metadata`:

```ruby
client = Anthropic::Client.new

vault = client.beta.vaults.create(
  display_name: "Alice",
  metadata: {external_user_id: "usr_abc123"}
)
puts vault.id # "vlt_01ABC..."
```

Vault IDs begin with `vlt_`. The `external_user_id` entry links the vault to the account record in the application's own system.

**Filling it.** Each credential is added with `client.beta.vaults.credentials.create(vault.id, display_name: "Alice's Slack", auth: {...})`. The vault ID comes first, as a positional argument, and the `auth` hash holds the secret, for example a Slack OAuth token.

**Use.** When Alice starts work, the session names her vault. Here `agent` and `environment` were created earlier, during setup:

```ruby
session = client.beta.sessions.create(
  agent: {type: "agent", id: agent.id, version: agent.version},
  environment_id: environment.id,
  async_tools: {type: "enabled"},
  vault_ids: [vault.id]
)
```

`vault_ids` is an array, so a session can attach one vault or several.

**Retirement.** A vault that is no longer needed is archived with `client.beta.vaults.archive(vault.id)`.